# Questions administrators ask about `/resume` on SSH hosts

These answers cover Claude Desktop 6.28899.6 or later on Amazon Bedrock, where `/resume` continues a Claude Code session saved on a Linux or macOS SSH host.

**What do I tell users to do?**
In **Code**, they start a new session on the host in the earlier session's folder. Before sending anything they type `/resume`, select **Trust workspace** if asked, pick a session, and send a message.

**Which model does the resumed session use?**
It uses the model and effort level that were selected at the moment the user typed `/resume`.

**Our devices reach Bedrock through a VPC endpoint. Is that accepted?**
A VPC endpoint for `bedrock-runtime` counts as sending requests straight to Amazon Bedrock. Endpoints for `bedrock-runtime-fips` and `bedrock-mantle` count from Claude Desktop 7.37095.0.

**Can we use preinstalled programs on the host?**
Not with `/resume`. `sshHostProgramsPreinstalled` must be `false` or unset.

**Where does the engine's credential come from?**
The engine needs one on the host. Either your credential kind works on a remote host, or a launcher supplies it. A launcher is a program that starts Claude Code, and it has to be named in the host's managed settings.

**What does a launcher setup need?**
Name the launcher in the host's Claude Code managed settings, and set `claudeCodeProcessWrapperEnabled` to `true` on the device. On Amazon Bedrock, `/resume` is unavailable with a launcher that those settings don't name and that locates Claude Code itself.

**How quickly must the launcher respond?**
It has 33 seconds to answer `auth status --json`, or 15 seconds before Claude Desktop 7.37095.0. It answers by passing those arguments on, adding no `{` or `}` to standard output. This provider check runs before sessions are listed, when one is selected, and at the first message.